The tool search tool on the Claude API defers tool definitions, which reduces how much of the context window they consume. Tool definitions are part of the request, so they count toward the context window just as the system prompt and messages do. Deferring them is one way to cut the context spent on the definitions themselves.